**Q: My manager asked what the Claude for Manufacturing daily report is supposed to improve. What does it measure itself on, and when do losses get priced?**

The daily-production-report skill in Anthropic's Claude for Manufacturing plugin names three metrics: OEE (overall equipment effectiveness) visibility, supervisor hours, and downtime and scrap cost visibility.

On pricing, the skill's Step 5 prices both downtime and scrap on every run, not only when a breakdown diagnosis fed into the report. Missing cost inputs are the exception and are stated: without a standard cost, scrap is reported in units, and without a downtime cost rate, downtime is marked as unpriced.